**Q: I'm new to the Claude API. I keep seeing `output_config.format` and `strict: true` mentioned together. Are they two names for one thing?**

They are two different features that together make up structured outputs in the Claude Messages API.

The first is JSON outputs, set through `output_config.format`. It controls the format of the response Claude writes back to you.

The second is strict tool use, turned on by setting `strict: true` on a tool. It holds the inputs Claude passes to that tool to the tool's schema.

Choose by asking which piece of data must follow a schema. If your code parses Claude's answer, use `output_config.format`. If your code runs a function with arguments that Claude supplies, mark that tool `strict: true`.